On Monday a construction scheduling tool opened a session for a large building project. On Wednesday its developer enabled background fan-out on the agent, yet the Monday session still handles every subcontractor file itself.

This is expected in Claude Managed Agents (beta). The `workflows` setting in the agent's `multiagent` block controls dynamic workflows, where the agent writes a program that runs many agents in the background. A session takes a copy of that setting at creation time, and later edits to the agent don't reach a session that already exists.

To get the new behavior, create a session from the updated agent, shown here in Python:

```python
session = client.beta.sessions.create(
    agent=agent.id,
    environment_id=environment.id,
)
```

The reverse holds too: disabling `workflows` on the agent leaves older sessions with the enabled setting they copied. Dynamic workflows require the `multiagent_20261001` type, which Amazon Bedrock doesn't support.